**An employee left, and I figured the Claude artifacts he shared with our org would vanish with him. They didn't. How do we take them down?**

Artifacts shared with your organization stay shared after their creator leaves. On Team plans, they stay on Explore. On Enterprise plans, they stay on Explore only if someone turned on "Show on Explore," an owner added them, or they're featured. An owner or Admin can remove them.

To stop sharing one, an Owner or Primary Owner opens Organization settings > Artifacts, finds it by name under Published artifacts, and chooses "Stop sharing with [organization name]" or "Delete" from its menu. Legacy artifacts, the kind shared with "Share & copy link," aren't in that list.